**Q: Why do trivial messages like "thanks!" or "what can you do?" lag so much on Claude Fable 5.2? They cost more than I expected, too.**

Check your effort level, which sets how much the model thinks. At `high` and above, Claude Fable 5.2 thinks before almost every reply, even a reply to a greeting. Because `high` is the default on the Claude API, you get this behavior unless you choose otherwise.

The fix is to use a lower effort for those basic turns. `low` suits quick back-and-forth, and `medium` suits chat. Adding a prompt instruction isn't a substitute: in Anthropic's testing, telling the model to answer directly without deliberating didn't stop it from thinking at `medium` and above.